**When I send the user off to log in with Zoom, I include the secret random string in the URL so Zoom can remember it, correct?**

Not the secret string itself. In the Zoom OAuth PKCE flow, as the Zoom plugin in anthropics/knowledge-work-plugins describes it, the app first generates the secret `code_verifier` and then derives the `code_challenge`, its SHA256 hash. Only the hash goes in the authorization request to `https://zoom.us/oauth/authorize`, with these parameters:

```
code_challenge={HASH}
code_challenge_method=S256
```

Zoom stores the challenge during authorization. Once the user authorizes the app, Zoom returns an authorization code. The verifier stays with the app at this stage and is sent only later, when the code is exchanged for tokens.